A greeting-card app generates short verses and has always sent a custom `temperature` value. The developer deliberately stays on a Claude API version earlier than `2026-10-21`, the version that removes `temperature`, `top_p` and `top_k`. She upgrades to a model from Claude 4.7 or later and is surprised by a 400 error.

An earlier API version does not protect the request on these models. Before `2026-10-21`, the error depends on the model and the value: Claude 4.7 and later models, along with Claude Mythos Preview, return a 400 error when `temperature`, `top_p` or `top_k` is set to a non-default value. Her custom `temperature` meets that condition.

She should remove the parameter from the request and describe the verses she wants in the prompt. Omitting it also prepares the app for version `2026-10-21`.